**I'm pretty new to this. What sort of jobs are scheduled deployments in Claude Managed Agents meant for, and once one is running, am I stuck with its timetable?**

Scheduled deployments, which run a Claude Managed Agent on a cron schedule, are meant for recurring work. Anthropic's examples are a nightly data sync, a weekly compliance scan and a daily digest.

You keep control after a deployment goes live. You can pause it, resume it or archive it at any time. You can also trigger additional runs on demand, so if you want the digest before its scheduled time, you can start an extra run yourself. Anthropic announced the feature as a public beta on the Claude Platform.